When an agent in Claude Managed Agents (beta) runs `git push` or `git pull` on an attached GitHub repository, or makes a GitHub REST call for it, the request gains its authentication outside the sandbox. An Anthropic-side git proxy handles that traffic and adds the token on the way out. The value that it adds is the `authorization_token` set on the `github_repository` resource.